**Does the engine's exclusion setting cover AGENTS.md?**

`AGENTS.md` files that Claude Code loads through its built-in agents-md plugin are subject to an engine setting as well as to the plugin's `instructionFiles` mode. The engine setting covers three categories of instruction file, namely user, project and local ones, and it applies equally to what the plugin reads. Its name is `claudeMdExcludes`.